Submitting a directory listing, managing existing ones, and checking observability for listings your organization has published are tasks that a custom role on a Claude Enterprise plan can delegate to a member set to "Custom." No read-only version of this access exists, so the role either manages the area or doesn't have it. The admin permission that grants these tasks is called Directory management, set to "Can manage."